The Wordpress MCP plugin in the Claude marketplace includes three components, named `wp-admin`, `wp-content` and `wp-woocommerce`. Site administration belongs to `wp-admin`, content management belongs to `wp-content`, and WooCommerce store management belongs to `wp-woocommerce`. All three operate through the WordPress MCP Adapter, which is the route the plugin uses to manage WordPress sites.